# Four DELETE calls in the Claude API's beta Organization endpoints, compared

Several organization resources in the Claude API are removed with `DELETE`, and each call has conditions of its own.

| Endpoint | Path |
|---|---|
| Delete Invite | `/v1/organizations/invites/{invite_id}` |
| Remove Federation Rule Workspace | `/v1/organizations/federation_rules/{federation_rule_id}/workspaces/{workspace_id}` |
| Remove Workspace From Service Account | `/v1/organizations/service_accounts/{service_account_id}/workspaces/{workspace_id}` |
| Delete External Storage | `/v1/organizations/external_storage/{external_storage_id}` |

**Invites.** Delete Invite deletes a pending invite. `GET` on the same path retrieves that invite by ID, and `GET /v1/organizations/invites` lists the organization's invites.

**Workspace removals.** The federation rule call and the service account call have the same credential requirement. Both need an OAuth access token with the `org:admin` scope, from `ant auth login --scope org:admin` or a workload identity federation rule, and neither accepts an Admin API key. For service accounts, that token is also what `POST` (add) and `GET` (list) on `/v1/organizations/service_accounts/{service_account_id}/workspaces` require.

**External Storage.** Here the resource is a bucket registered from the organization's own cloud account, and its state decides the outcome. Deletion is immediate for storage that is pending configuration, available, or active but never attached, unless an Enterprise Frontier Safeguards workspace policy lists it. All other storage receives a 400 that says what to do next. With `draining` storage, the 400 can mean that this very delete began a removal that can't be undone. Getting the storage settles the question: if `status.removal_started` is true, deleting it again later finishes the removal.